**Worked example: setting up a project channel with the Zoom Team Chat API**

A developer is scripting a channel for a new project and picks endpoints from the Team Chat reference in the Zoom plugin for Claude. Names in braces are placeholders for IDs.

The script first checks which channels the user has, then creates one. Both calls share a path, with GET for `getChannels` and POST for `createChannel`.

```
GET  /chat/users/{userId}/channels
POST /chat/users/{userId}/channels
```

DELETE on this same path is `batchDeleteChannelsAccountLevel`, which batch deletes channels and is filed under the account-level tag. The setup script does not call it.

Joining and leaving also share one path. POST is `joinChannel` and DELETE is `leaveChannel`.

```
POST   /chat/channels/{channelId}/members/me
DELETE /chat/channels/{channelId}/members/me
```

Next the script creates a mention group in the channel (`createChannelMentionGroup`), adds channel members to it (`addAChannelMembersToMentionGroup`), and lists them to confirm (`listTheMembersOfMentionGroup`).

```
POST /chat/channels/{channelId}/mention_group
POST /chat/channels/{channelId}/mention_group/{mentionGroupId}/members
GET  /chat/channels/{channelId}/mention_group/{mentionGroupId}/members
```

Upkeep uses the remaining mention group operations. GET on `/chat/channels/{channelId}/mention_group` lists the channel's groups (`getChannelMentionGroup`). DELETE on the `/members` path takes people out of a group (`removeChannelMentionGroupMembers`). To change the group's information, the script sends PATCH to `/chat/channels/{channelId}/mention_group/{mentionGroupId}` (`updateChannelMentionGroup`), and when the project ends it sends DELETE to that path (`deleteAChannelMentionGroup`).